Five tickets sit in a backend developer's queue, and she can give real attention to only one at a time. Yusuke Kaji, General Manager of AI for Business at Rakuten, described a way of working for exactly this in Anthropic's case study on Rakuten: "You can have five tasks running in parallel by delegating four to Claude Code while focusing on the remaining one." The approach depends on autonomy. Rakuten had found that most AI coding tools needed constant human guidance, whereas the case study says Claude Code did not. According to the case study, this autonomy has started to multiply engineering capacity across Rakuten.